**Auditing a wrapper library for watermark risks**

*Q: I inherited a service that calls Claude Opus 4.6 through a third-party library. We want its output watermarked. What should I inspect?*

Inspect two things: the library's settings and the request body it actually sends. A framework or client library might fill in the sampling parameters `temperature`, `top_p`, or `top_k` for you, even when your own code never mentions them. If any of them goes out with a non-default value, the output might not carry Anthropic's text watermark. Remove whichever of the three the library sets.

This check matters on Claude Opus 4.6 and equally on Claude Sonnet 4.6, Claude Opus 4.5, Claude Sonnet 4.5, Claude Haiku 4.5, and Claude Opus 3 (model access on request).